**Any downside to setting `OTEL_LOG_TOOL_DETAILS=1` for all Claude Code users? More logging seems harmless.**

There is a real trade-off. With this variable set, Claude Code adds command strings, server and tool names, and tool input to the audit events it exports over OpenTelemetry, such as `tool_decision`, `tool_result` and `mcp_server_connection`:

```bash
export OTEL_LOG_TOOL_DETAILS=1
```

That detail is useful for auditing Bash commands and MCP calls, because it shows what ran and with which arguments. It can also contain the same sensitive content as the session itself, and that content then lands in your telemetry collector. Enable the variable only when the collector is approved to hold that content.